The account-research skill of the Common Room plugin, in Anthropic's knowledge-work-plugins repository, has Claude offer to save a researched company that isn't in Common Room. Claude asks "Want me to save [Company] to Common Room?" and acts only if the user agrees. It then creates the organization with `commonroom_create_object`. When Prospector, Common Room's data on companies outside the workspace, found the company, Claude passes `prospectorCompanyId`; otherwise it passes the domain.